Horoscope writers at a magazine store their house-style instructions as a named template on the company's Model Context Protocol (MCP) server. The Python job that drafts each column fetches the template, then rebuilds every message by hand into the shape that Claude accepts.

The Anthropic Python SDK does that reshaping with `mcp_message`, one of its client-side MCP helpers. The function takes a single MCP prompt message and returns it in Claude API message format, so it is applied to each item in `prompt.messages`. With `client` as an `AsyncAnthropic()` instance and `mcp_client` as an initialized MCP session:

```python
from anthropic.lib.tools.mcp import mcp_message

prompt = await mcp_client.get_prompt(name="my-prompt")
response = await client.beta.messages.create(
    model="claude-opus-5-6",
    max_tokens=1024,
    messages=[mcp_message(message) for message in prompt.messages],
)
```

MCP prompts need these helpers, because the MCP connector's `mcp_servers` parameter suits cases that only need tool support. Content that the Claude API doesn't support raises `UnsupportedMCPValueError`.